**I've applied plenty of Terraform. For the Enterprise Frontier Safeguards storage file, is it fine to tweak a few lines and type `yes` without going through the plan?**

Neither is fine here. For customer-owned storage on Amazon S3 in Enterprise Frontier Safeguards (beta), leave the Terraform file unedited. The commands in the Claude Console's **Connect storage** dialog already carry your values, so run those from the folder where you saved the file.

Read the plan before you answer `yes`, and do that for each later apply as well as the initial one. The first plan has a firm stopping rule: if it lists any resource to destroy, don't continue. One known way to cause damage is applying a seven-role file over a working setup with fixed role names, which deletes those roles.